Window cleaners book jobs through a dispatcher built on the Claude API. After Claude requests a weather lookup, the developer appends the reading as ordinary chat text, "weather: 15 degrees", with nothing tying it to the call that asked for it.

Tool use has a dedicated block for this. A `tool_result` points back to Claude's call through `tool_use_id`, set to the `id` of the `tool_use` block. Position matters as well: first an `assistant` message holding Claude's earlier `response.content`, then a `user` message whose content list contains the `tool_result`. In Python:

```python
weather = "15 degrees Celsius, partly cloudy"
messages += [
    {"role": "assistant", "content": response.content},
    {
        "role": "user",
        "content": [
            {"type": "tool_result", "tool_use_id": tool_use.id, "content": weather}
        ],
    },
]
```

A second `client.messages.create` request sends these messages, and Claude uses the result to answer the original question.